Lena is writing a small status tool for her research lab. It has to show which credential was most recently added to the lab's Claude API vault and tell her whether more entries exist beyond those on screen. She planned to sort the results herself and to guess at the end by counting rows.

Neither workaround is needed with the beta List Credentials endpoint, `GET /v1/vaults/{vault_id}/credentials`, whose response has two fields. The `data` field is an array of `BetaManagedAgentsCredential` objects, the credentials on the current page, ordered newest first. The `next_page` field is a pagination token for the following page, such as `"page_MjAyNS0wNS0xNFQwMDowMDowMFo="`, and it is null when no more results remain.

Lena's tool can therefore take the first item of `data` on the first page as the newest credential returned, and check `next_page` for null to learn whether the list is complete.